**Worked example: when extra detail passes an LLM judge**

The Claude Cookbook guide "Retrieval augmented generation" (July 2, 2024) recorded an evaluation in which Claude 3 Haiku answered questions about Claude's documentation and Claude 3.5 Sonnet judged each answer against a reference. The judge generally accepted additions that did not contradict the reference, and it rejected answers missing a critical piece. Each of the following answers was marked correct.

**Image file sizes.** The reference gave the size limits of that time: 5MB per image for the Claude API and 10MB per image for claude.ai. The generated answer stated both and added the count limits, 20 images per API request and 5 images per turn on claude.ai. Nothing conflicted, so it passed.

**The `input_type` argument.** The reference said that `input_type` can be passed to specify whether input text is a "query" or a "document". The generated answer said the same and went on to describe how the setting affects processing. The essential point was intact.

**Choosing a model.** The reference advised picking a model that balances speed and output quality for the specific requirements. The generated answer agreed and added remarks on Chain of Thought and latency, which the judge found compatible.

**Fastest model.** Both answers named Claude 3 Haiku as having the fastest comparative latency at the time. Added context about classification tasks and other models did not change the verdict.

Accuracy alone was not sufficient in this run. Other answers with mostly accurate content were marked incorrect because one critical element of the reference was absent.